At a university's IT office, a developer copies a Claude reporting query from a colleague at the system's central administration. There it splits usage by member organization and by team. On the developer's own key it fails.

Two dimensions of the Usage and Cost Analytics API (beta) account for this, because they return errors where most inapplicable dimensions simply come back `null`.

The first is `organization_id`. That dimension and its `organization_ids` filter, written `organization_ids[]` in curl, give an error to every caller other than a parent organization's key. Reporting across child organizations takes a `read:analytics` key created at the parent organization level.

The second is `rbac_group_id`, which errors when teams aren't available to the organization.

The developer can remove whichever of the two doesn't qualify and group by `model` or `actor`, which apply to every organization.